**Token placement in a GitHub request decides who sees it**

Put a token in the body or query string of a GitHub request from a Claude Code session that uses Anthropic-managed git, and Anthropic receives it, along with the request's cookies and the response from GitHub. Put it in `Authorization`, and it isn't used, because that header is removed together with `Proxy-Authorization` and the headers you chose to strip. These rules describe the GitHub relay of the self-hosted Agent Proxy.